Python SDK 1.2.0 is the first Python release of the Claude SDK in which `client.beta.skills` leaves out the `skills-2025-10-02` header. From then on, the beta namespace returns the same Skills API response shapes as `client.skills`. The matching first releases in other languages are:

- TypeScript SDK 0.122.0
- Go SDK 1.68.0 and C# SDK 12.44.0 (`client.Beta.Skills`)
- Java SDK 2.59.0 (`client.beta().skills()`)
- PHP SDK 0.45.0 (`$client->beta->skills`)
- Ruby SDK 1.67.0

Older releases still send the header from this namespace.